**You might not need the Platform ZDR terms at all**

Having accepted zero data retention (ZDR) terms in the past can make the Platform Zero Data Retention terms unnecessary for your company, and so can having nothing but non-promptable offerings. A separate reason to stop is a Verification Portal offer to link your organization with another, since reversing such a link is not something you can do on your own. In each of these situations, ask your Anthropic account team first.